A thousand separate classification jobs might open with identical instructions, each in its own Claude API conversation. Relying on automatic caching alone does not spread cost across them, since it pays back only within a single conversation, and in some cases it adds cost with no saving. The same gap arises when parts of the prefix update on different schedules. The remedy is an explicit breakpoint on the static prefix, which cut per-task cost by about half in the worked example of Anthropic's cookbook. For agent loops, pair it with top-level automatic caching to cover the growing tail.